**Is there a built-in way to repeat an agent job every hour?**

*Our monitoring agent on Claude Managed Agents should check in hourly. Right now a teammate's script creates the session, and I assumed that was the only option.*

You don't need an outside script. Managed Agents offers scheduled deployments (beta, header `managed-agents-2026-04-01`). A scheduled deployment runs an agent on a recurring cron schedule, and every time the schedule fires it creates a session autonomously, without your code making the call. An hourly monitor is a typical use. The feature is meant for work with a predictable cadence, so nightly triage and weekly compliance scans suit it equally well.